**Authorized in the browser, but not connected yet**

Aiko, a procurement officer, has approved the sign-in in her browser and returns to the Claude add-in in Excel, which still wants something from her. In an organization that manages Claude for Microsoft 365 from the Enterprise Admin Console, the last step depends on the provider:

- **Gateway**: enter the admin's token and select "Continue".
- **Foundry**: enter the admin's API key and select "Continue".
- **Vertex AI**: enter the client ID and secret, select "Continue", sign in with a work Google account in the browser, select "Copy sign-in code", and paste the code into the add-in.
- **Bedrock**: enter nothing, because the add-in uses the Microsoft work account.

Gateway and Foundry members need no token or key where Microsoft sign-in is set up and available. If another Office app later asks Aiko to log in, she repeats the login, authorization, and credential steps there.